**Before and after: rewriting the scoring plan for a refund agent**

A team is evaluating an agent, built on the Claude API, that answers customers and issues refunds that cannot be reversed. Their first scoring plan and its revision are compared here.

| Topic | First plan | Revised plan |
|---|---|---|
| Reply quality | One blended score | Three metrics, `{correct, formatted, concise}` |
| Wrong refunds | Averaged over all cases | Fail-on-any |
| Penalties | Heavy deduction for each failed attempt | Reduced until attempting the task pays |
| Grader crash | Case counted as failed | Case logged as `status: error` |

**Reply quality.** Correctness, formatting and brevity are independent properties, so each became its own metric. Such atomic checks reproduce better than a blended number, are easier to calibrate, and show which property slipped. Where an LLM judge (a model acting as grader) does the scoring, one call per property is preferred.

**Wrong refunds.** The mean stayed in place for reply quality, because it answers the question of how good a typical reply is. An irreversible action, like data deletion, is rare and high-stakes, and the many easy cases dilute it in a mean. Fail-on-any, where a single occurrence fails the run, or a worst-case figure reflects that risk better.

**Penalties.** Under the first plan, the deductions for a clumsy attempt outweighed the reward for a resolved case. An agent that never acted would therefore have scored best. Any partial-credit or penalty rule needs this check for degenerate policies that it makes optimal.

**Grader crash.** A grader that falls over says nothing about the agent's work. Counting the crash as a model failure would charge the agent for a bug in the grader.